`addListener` registers a delegate with the Zoom Video SDK, and the Zoom plugin's Windows session join pattern calls it before `joinSession`. The delegate is the object that receives SDK callbacks; in the example it is `MyDelegate`, a class derived from `IZoomVideoSDKDelegate`. With `g_sdk` as the `IZoomVideoSDK*` and `context` as the join settings, the correct order is:

```cpp
g_sdk->addListener(new MyDelegate());
g_sdk->joinSession(context);
```

The example warns that callbacks will be missed if the two calls are reversed.